Gamma relied on Claude for well over half of its AI features at the time Anthropic published its customer story on the company. The same story gave the size of the AI-powered presentation platform's team as 16 people, and said that this team supported 17 million users. Gamma had moved Claude into production after a positive A/B test of Claude 3 Haiku.